**The `actor` object in Get Per-User Token Usage rows**

`actor` identifies the user to whom a row's usage is attributed in the `data` array returned by the Claude API's legacy Get Per-User Token Usage endpoint (`GET /v1/organizations/analytics/user_usage_report`; Claude Enterprise plan, `read:analytics` scope). Its `type` is always `"user_actor"`. Anthropic's example response also shows `user_id`, `name`, `email_address` and a boolean `deleted`:

```json
"actor": {
  "deleted": true,
  "email_address": "jane@example.com",
  "name": "Jane Smith",
  "type": "user_actor",
  "user_id": "user_01AbCdEfGhIjKlMnOpQrSt"
}
```